Other developers may already have built MCP servers that expose the capabilities an application needs. Using them does not call for writing another server, since a real-world project typically implements only one side of the MCP architecture. The developer's work is the component that connects the application to those existing servers, and that component is an MCP client, which can be built on its own.